Guessing from the pattern of other variable names, a developer on a pet-grooming appointment bot spends an afternoon hunting for an environment variable that would add a custom header to model calls. No guess has any effect.

There is no such variable. On a self-hosted Claude Managed Agents server, `inference.headers`, the map of header names to values that is added to every model call, is a file-only setting. So is `inference.model_id_overrides`, the map from model IDs to the exact IDs that `bedrock`, `vertex`, or `foundry` expects. Neither map has a default, so nothing applies until you write it.

Both go in the server's YAML settings. With Docker Compose, that is `compose.config.yaml`, beside `docker-compose.yml`. On Kubernetes, it is the `server.config` value of the server Helm chart, edited in your values file. Restart the servers afterward and check that they started.